**Safety and compliance in the Slack and Anthropic partnership**

Anthropic's commitment to safety and compliance solidified its partnership with Slack, according to Anthropic's customer case study on the company. The study lists "Safety and Compliance" among the technical advantages behind Slack's AI features built on Claude. It explains that Slack's AI solution has to meet the security and data protection needs of all customers, especially large enterprises.